**I use the MCP Inspector over SSH on a headless Linux box. I never configured storage, so I assume nothing sensitive is written to disk, right?**

That assumption is wrong. When the keychain probe fails, the MCP Inspector automatically writes secrets to `~/.mcp-inspector/secrets.json`, and the file is unencrypted unless you supply a key. This happens on a headless server or SSH session with no D-Bus session, on Linux without libsecret or a running Secret Service, and on Android/Termux.

The file has mode `0600`, which only blocks other non-root users. It does not stop root, it does not cover backups or copies of your home directory, and it does not stop any program running as you. That last group includes the stdio servers the Inspector itself starts.